# Troubleshooting: common EFS snags when serving end customers

These entries are for companies that offer Enterprise Frontier Safeguards (EFS) on Claude to their own customers, called end customers. Each offering is classified as promptable or non-promptable, and requests are attributed to user profiles by ID.

**A prospect wants our promptable offering but isn't eligible.**
EFS is off the table for that customer on this offering. Promptable offerings deliver EFS solely to eligible end customers, and eligibility must already hold when you first serve them. You can still take the customer on: serve them with standard data retention and human review.

**Many end customers were affected at once by a restriction.**
Check whether they sit under the same shared user profile, meaning one profile that covers several end customers. A restriction or ban placed on a shared profile lands on everyone it covers.

**Our non-promptable offering runs on Claude Platform on AWS, and we don't know which rules to follow.**
Hold off on creating user profiles. For a non-promptable offering on any cloud platform, Claude Platform on AWS included, your account team tells you which EFS requirements apply, and that conversation comes first.

**A teammate applied the promptable and non-promptable requirements to a ZDR request.**
Those requirements concern offering EFS to end customers. Zero data retention (ZDR) has a different starting point, which is checking which end customers are eligible.